A parenting-brand copywriter wants an opening shot that feels filmed on a mother's own phone, and he wonders how a picture that looks right at a glance could still be wrong. The QuickDesign skill in the anthropics/claude-plugins-community repository cites a production case of exactly this.

A mom-selfie hook segment was given a banana edit, meaning a Nano Banana image edit, in third-person framing: the mom held a phone while the viewer watched from outside. The user had wanted a true selfie point of view, with the camera as the phone and the mom looking directly at the viewer. No approval gate stopped the chain, so the edit went automatically into Seedance video generation and burned about 360 credits on the wrong framing. The skill now has Claude show each such edit and wait for approval before running Seedance.